When someone views a Claude artifact, the compliance activity feed at GET `/v1/compliance/activities` in the Claude API records the view. The record says which artifact was seen through `claude_artifact_id`. If the version served to the user is known, it appears in `claude_artifact_version_id`; otherwise that value can be missing or null, so code that reads the feed should not assume it is there. The activity type for these view records is `claude_artifact_viewed`.